**I've never opened Claude Code, but I'm comfortable in a terminal. Is Claude Code in Action a good first introduction?**

It isn't designed as a starting point. The Claude Academy course Claude Code in Action assumes that you already use Claude Code for single prompts, and it also expects basic familiarity with Git and the command line. Your terminal experience covers the command-line part, but you should get some hands-on time giving Claude Code individual prompts first, and make sure you know Git basics. The intended audience is developers who are past that stage and want workflows that run longer, need less supervision, and extend across a whole team.